Besides flagging defective clauses, Anthropic's triage-nda skill (legal plugin, knowledge-work-plugins repository) tells Claude to rate a document RED, its class for significant issues, when the document is not actually a non-disclosure agreement. The skill explains this as a document that contains substantive commercial terms, exclusivity, or other obligations beyond confidentiality. That finding alone is sufficient for the RED classification.